**Q: I was told I have to finish "AI Fluency: Framework & Foundations" before Claude Academy's "AI capabilities and limitations". True? And do they overlap?**

That's mistaken: AI Fluency isn't required first, and the two courses are designed to be taken in either order. They are companions that approach human-AI collaboration from opposite sides. "AI Fluency: Framework & Foundations" teaches the four human competencies of the 4D Framework: Delegation, Description, Discernment and Diligence. "AI capabilities and limitations" teaches the machine properties that those competencies respond to. If you happen to finish AI Fluency first, you'll recognize where each machine property connects to the 4Ds, but starting with "AI capabilities and limitations" works too.